A restaurant chain has added a reservations service on a second host, and its systems administrator, Carlos, wants an existing Claude Tag login to cover it too. He hopes to skip digging out the original secret.

He will need it. The login is a credential held by a Bundle, a Claude Tag configuration, and it is changed with Update Bundle Credential in Anthropic's beta organization API:

```
POST /v1/organizations/claude_tag/bundles/{bundle_id}/credentials/{credential_id}
```

The request must include the secret in two cases: when the update lets the credential match requests that it did not match before, and when it changes a setting in `auth`. Covering the new host is the first case. Carlos cannot fetch the secret from the API, because reading a credential does not return it.